Public certificate authorities are not trusted for `https://` routes in a default Claude Enterprise MCP tunnel proxy configuration, and no CA bundle is set either, so such a route needs a trust setting first. There are two ways to provide one in `mcp-proxy`. To trust public CAs and any CA added to the image, change `upstream.tls.include_system_cas` from `false` to `true`. To verify against a bundle of your choice, mount that bundle in the proxy's container and put its path in `upstream.tls.ca_file`.